**Looking up a Claude model's limits programmatically**

A program sometimes needs to know what a Claude model can do and what limits apply to it, without a person reading a specification table and copying values by hand. One example is an internal tool that shows engineers the capabilities of a model they are considering. On Claude Platform, the feature for querying model limits and capabilities in code is the Models API.